# Incident write-up: a tightened allow list silenced one subagent

This example incident involves a multiagent session in Claude Managed Agents (beta, header `managed-agents-2026-04-01`).

**Setup.** The session's agent (the agent that the session runs) set `allowed_domains` on `web_fetch` to `example.com` and `example.org`. A pricing agent in the `predefined_agents` list of `subagents` had its own `allowed_domains` with the single entry `example.org`.

**Change.** While the session was idle, an engineer updated the session's tools and reduced the list to `example.com`. Such an update is supported on an idle session. The new lists govern the rest of the session, and every thread applies them from its next turn.

**Symptom.** On its next turn the pricing agent still had `web_fetch`, yet each call came back as a `url_not_allowed` error containing `no domain is permitted`. The tool description gave the model the same information.

**Cause.** The engineer expected the update to rewrite every agent's list. It does not touch a listed agent's own lists, which remain as the agent's definition set them when the session was created. The pricing agent therefore kept `example.org`, while the session's agent now allowed only `example.com`. A tool reaches a host only if every `allowed_domains` list covers it, and these two lists shared nothing. In that state the tool stays available and all calls fail.

**Fix.** Once the session was idle again, the engineer updated its tools to restore `example.org`.

**Prevention.** Each listed agent's `allowed_domains` should sit inside the `allowed_domains` of the session's agent. Before any mid-session edit, the team now compares the proposed list with each listed agent's list as it stood at session creation.